**Ten minutes or thirty? Two pauses, two ceilings**

An async tool loop on the Claude Messages API pauses for background work in two different situations, and Anthropic's Python tutorial limits each on its own. When Claude calls only the `wait` tool, the loop leaves that call unanswered for at most ten minutes. When Claude ends its turn with a call still running, the loop waits for up to thirty. Only the shorter value appears in the request, as `max_wait_seconds` on the `wait_20261101` tool entry. The ten-minute ceiling is `MAX_WAIT_SECONDS = 600`, and the thirty-minute one is `MAX_IDLE_SECONDS = 1800`.